**Opposite limits, same class**

Consider two features built on Claude that are restricted at opposite ends. In the first, a shopping assistant, people phrase questions freely but receive nothing beyond the developer's listings, so only the output is limited. In the second, a meeting recap, people get a summary produced from instructions that the developer wrote, so only the instructions are limited. Provided the product enforces its limit, either design lands in the same category on Claude Platform: non-promptable.